**How to compute a seasonal factor in the inventory-planner skill**

These steps follow the seasonality rules of inventory-planner, a skill in Anthropic's Small Business plugin. They apply when a business has a year or more of sales history, which the skill defines as at least 400 days. A seasonal factor is a multiplier that scales an item's sales rate for the period being planned.

1. **Choose the level.** The comparison can run per item or per category. For items with thin individual history, prefer the category-level factor, since one SKU's year-ago numbers are noisy and the category's are not.

2. **Compare windows.** Set the upcoming planning window against the same calendar window last year:

```
seasonal_factor = units_sold(same window, last year) ÷ units_sold(trailing 28d, last year)
```

3. **Look for a stockout in last year's window.** An item that was out of stock last June recorded fewer units than customers wanted. A factor built from those units understates demand and will under-order this June. Claude is told to say so instead of applying the factor.

4. **Test for extremes.** A result above 3x or below 0.3x goes to the owner rather than being applied silently. Values that far out usually point to a promotion, a stockout or a one-time event in last year's data, not a real season.

5. **Apply the factor.** It multiplies the sizing velocity, which is the 28-day sales rate. It is also applied to the stockout velocity when projecting into the season.

In the skill's sample report, a compressor selling 0.4/day over 28 days with a 1.9x factor is sized at 0.76/day.